# How to handle usage limits when running Claude Code in the Desktop app

**Watch the allowance before it runs out.** Click the usage ring in the Claude Desktop app to see what remains. Claude Code can also warn you as a usage window nears its end, with wording like this:

```text
You've used 85% of your session limit · resets 3:45pm
```

Another way to keep the remaining allowance in view is to add the `rate_limits` fields to a custom status line.

**Let an interrupted turn resume.** When the session limit stops you in the Code tab, a session-limit card appears. Check **Auto-continue when limits reset** on that card. The Desktop app then shows the retry time on the card and retries the turn after the reset.

Claude Code has its own form of this wait. In an interactive session signed in with a claude.ai subscription, it can stay in the open session and pick the task up again shortly after the reset. Versions before v2.1.234 had no such wait.

**Turn automatic continue off.** Unchecking the box is only half of it. Also switch automatic continue off in the Claude Code CLI.

**Respond to the 1M context error.** `Usage credits required for 1M context` appears when a request needs the 1M-token context window and your plan includes it only through usage credits. In a session that the Desktop app runs, the hint attached to this error lists no commands. It sends you to the claude.ai usage settings page. On Team and Enterprise plans, it tells you to turn on usage credits at claude.ai/admin-settings/usage or to ask your admin.